Could a longer identifier that merely begins with the same characters slip through? A developer of a translation tool for hiking-trail signs raises this after deciding to recognize her Azure service by its token subject.

Federation rules in Workload Identity Federation, which control the exchange of Microsoft Entra tokens for Claude API access tokens, can match the token's subject (`sub`) with `subject_prefix`. The field works in addition to the `claims` map or instead of it. For Entra managed identities, `sub` is a fixed-length canonical GUID, so a `subject_prefix` containing the full 36-character object ID matches that subject only. No such subject has extra characters after the 36th.

The exactness comes from Entra's subject format and is not a general property of `subject_prefix`, so she should not carry the assumption over to other identity providers. With fewer than 36 characters, or with a wildcard, the prefix matches more identities than intended.